Archiving in Claude Managed Agents (beta) can target an individual subagent's event stream, known as a session thread, inside a multiagent session. Identify the thread by its session ID and thread ID, then send `POST /v1/sessions/{session_id}/threads/{thread_id}/archive`. This is a different endpoint from `POST /v1/sessions/{session_id}/archive`, which archives a session. The thread-level call is named ArchiveThread.